**I thought Managed Agents transcripts vanished when a session finished. Doesn't that make session threads eligible for zero data retention?**

No, transcripts don't vanish when a session finishes. Claude Managed Agents (beta) sessions are stateful resources, and their transcripts persist until you delete them. Session threads, where each agent of a multiagent session does its work, are not eligible for zero data retention (ZDR). One exception exists: self-hosted Managed Agents under Legacy ZDR. Outside that case, treat session threads as not ZDR eligible, and expect a session's transcript to stay stored after the agents stop working, until you take the step of deleting it.